**`"updates"` vs `"summarized"` for `thinking.display` on Claude Fable 5.2: which one, and do I need a header?**

Both expose the progress updates that Claude Fable 5.2 writes between tool calls, which are empty at the default `"omitted"`. They differ in how much comes back:

- `display: "updates"` returns a short summary of each update. This value is in beta and needs the `thinking-display-updates-2026-08-18` header.
- `display: "summarized"` returns the updates along with summarized reasoning.

Pick `"updates"` when brief status notes are all your users need, and `"summarized"` when they should also see a summary of the model's reasoning. Either way, the setting alone won't change your interface. The updates arrive in `thinking` blocks, so your client must render the non-empty ones that appear between tool calls.